"Did it freeze?" is the most common support message for a chess-coaching app. Players submit a finished game, and the screen stays blank while Claude analyzes it.

The Claude API offers something real to put on that screen. With thinking (Claude's reasoning before it answers), an application can stream the response, show a summary of the thinking as it arrives, and then show the answer. The chess app can fill an "analyzing" panel with the summary and switch to the coaching notes when the answer begins.

Showing the summary adds nothing to the bill. Writing it has no charge, and the bill is the same for every `display` value, while the full thinking is billed as output tokens. If the app logs how many tokens went to thinking, it must wait for the end of the stream, because `output_tokens_details` arrives only in the final `message_delta` event.